Reliable tool-calling decisions, multi-step reasoning for complex data operations, and understanding of proprietary domain-specific languages were the three capabilities in one company's evaluation of foundation models. The testing covered multiple model providers and ran for 18 months. The company was Matillion, maker of a data integration platform, and it selected Claude, which Anthropic's case study says consistently beat the other models on every metric in Matillion's tests. No specific Claude version is given for that result.